A developer who authored a Model Context Protocol (MCP) proposal has written his tests and now needs to list which test covers which rule, but he does not know what shape the list should take.

SEP-2484 (created 2026-03-27, status Final) defines it as the traceability file, kept in the MCP conformance repository. It has three top-level keys: `sep` for the SEP number, `spec_url`, and a `requirements` list. A tested requirement has `check` and `text`. An untested one has `text`, an `excluded` reason and, optionally, an `issue` link.

```yaml
sep: 1234
spec_url: https://modelcontextprotocol.io/specification/draft/section#anchor
requirements:
  - check: sep-1234-foo-present
    text: "MUST include `foo` in the response"
  - text: "MUST retry on 503"
    excluded: "Requires fault injection; not currently supported by framework"
    issue: https://github.com/modelcontextprotocol/conformance/issues/N
```

He saves it as `sep-1234.yaml`.